Before the Alvarez review, a client service associate needs to know who owns each of the couple's brokerage accounts and who is named to inherit them. In Step 4 of the estate-and-tax-brief skill, part of Anthropic's Claude for Financial Advisors plugin, that information comes from the custodian, for example Schwab. The custodian supplies each account's actual registration or titling: individual, joint, IRA/Roth, or trust, and if a trust, which one. It also supplies the owners and their roles, plus the named beneficiaries on file where the custodian reports them. One step has to come before that pull. A custodian knows accounts, not households, so the skill tells Claude to find the household's accounts first, in the way the plugin's rule file `partials/rules/account-only-systems.md` describes.